**How do I get the Claude Java client to pick up my key without putting it in the code?**

Call `fromEnv()` when you create the client in the Anthropic Java SDK:

```java
AnthropicClient client = AnthropicOkHttpClient.fromEnv();
```

Despite the name, it reads Java system properties as well as environment variables. The system properties are `anthropic.apiKey`, `anthropic.authToken` and `anthropic.baseUrl`. The matching environment variables are `ANTHROPIC_API_KEY`, `ANTHROPIC_AUTH_TOKEN` and `ANTHROPIC_BASE_URL`. When both members of a pair are set, the system property takes precedence.

For a credential set outside your code, prefer the environment variable over a `-D` flag, because other users of the same computer might be able to read the command line.